# Questions and answers: model coverage and data eligibility for dynamic workflows

Dynamic workflows let an agent in Claude Managed Agents write a workflow, which is a program that runs many agents and combines their results, and then start a run of it. The feature is in beta.

**Is Managed Agents API support limited to certain models on some platforms?**
Support is listed as "All models" on the Claude API, on Claude Platform on AWS, and on Claude Models on Google Cloud (Anthropic managed). The listing is the same for the three.

**Since all models are covered, can a different model make workflows eligible for zero data retention?**
No. Model coverage and data handling are separate matters. The zero data retention (ZDR) status is stated for Managed Agents itself: not eligible. The one stated exception depends on deployment and terms, namely self-hosted Managed Agents under Legacy ZDR.

**Could an agent that leaves dynamic workflows turned off be HIPAA eligible?**
Turning the feature off changes nothing on this point. Managed Agents as a product is not eligible for HIPAA, and the status applies to all of its sub-features. Dynamic workflows are one of those sub-features.

**Which endpoints fall under this data handling status?**
Three endpoints are named:

* `/v1/agents`
* `/v1/sessions`
* `/v1/environments`

For each of them, the HIPAA status is "not eligible", and the ZDR status is "not eligible" with the self-hosted Legacy ZDR exception described above.